Company rules at Marek's logistics firm forbid placing long-lived secrets on staff laptops. He administers Claude Desktop on 3P with `inferenceProvider` set to `anthropic`, which sends inference to Anthropic's Claude API, and he can't simply paste one API key into the managed configuration.

A credential helper fits his case. It is an executable that obtains a short-lived credential at runtime, and it is meant for places where static keys aren't allowed. Marek sets `inferenceCredentialHelper` to that executable instead of filling in `inferenceAnthropicApiKey`.

In the in-app configuration window (**Developer > Configure Third-Party Inference…**), the same choice is made by setting **Inference provider** to **Claude API**, choosing **Helper script** as the **Credential kind**, and entering the full path to the helper.